An IT administrator has been asked to link the company's Duvo automations to other systems, which means handling logins, secrets and authorization. Before approving the Duvo plugin from the Claude marketplace, she checks which of its tools touch this plumbing.

They fall into two groups. Five tools concern connections, credentials and integrations: `createConnection`, `createCredential`, `createCustomIntegration`, `authorizeMcpOAuth` and `checkMcpOAuth`. The last two form a pair around MCP OAuth, one to authorize and one to check.

The second group attaches things to a revision in Duvo. `attachRevisionIntegrations` attaches integrations, `attachRevisionLogin` attaches a login, and `attachRevisionSecret` attaches a secret.

The verbs in the names help her sort the work: the `create` tools make a connection, credential or custom integration, while the `attachRevision` tools tie items to a revision. She sees the same names under "Tools" at claude.com/marketplace/plugins/duvo-mcp.